**Hiding message times and running marketplace commands in VS Code**

Times began appearing on messages by default for VS Code users on October 5, 2026, with Claude Code version 2.1.290; to hide them, use the setting named Claude Code: Show Message Timestamps. In the same release, a plugin marketplace's install or update command became something a user could review and then run, and the place for it was the Manage plugins dialog.